Clearing one user's spend limit, setting a new one, or turning down a request for an increase are all changes that an Enterprise Admin API key makes through the Spend Limits API, and approving a request is another. The scope that permits them is `write:spend_limits`. Looking at which limit applies to each Claude Enterprise member, or at the increase requests members have submitted, takes the companion scope `read:spend_limits`.